One test in a genealogy app's suite has been running for four hours. The app streams family-history narratives from the Claude API, and the developer's watchdog, which cancels a request once data stops arriving, never triggered.

The watchdog is an inactivity timer, and a hung streaming connection can defeat it. Such a connection can emit keepalives indefinitely, so the stream looks alive while no answer is coming, and the worker slot stays occupied.

Each eval case needs a hard wall-clock ceiling: a limit on the total time the case may take, independent of whether the stream appears live. Only a ceiling on total case time reclaims the slot in this situation. When it fires, the runner writes the attempt to `errors.jsonl`, the sidecar file for attempts with no scorable output, as a timeout, never as a zero.